A context timeout, `option.WithRequestTimeout()` and `option.WithStreamIdleTimeout()` are three timeout controls in the Anthropic Go SDK, and each covers a different span of a Claude API call. The context timeout bounds the entire call, with every retry counted inside it. `option.WithRequestTimeout()` bounds one attempt, so each retry gets that limit. `option.WithStreamIdleTimeout()` concerns a stream that has already started and sets how long it may go without receiving data. Its default is 5 minutes, and `0` means no limit.

```go
ctx, cancel := context.WithTimeout(context.Background(), 5*time.Minute) // whole call
defer cancel()

client := anthropic.NewClient(
	option.WithRequestTimeout(20*time.Second), // each attempt
	option.WithStreamIdleTimeout(0),           // no idle limit on streams
)
```